Billing account names are visible to Claude when a tenant administrator asks a question in the Claude for Government admin portal, because they appear in the page summaries that Claude can read. Five tenant pages are summarized: **Admins**, **Billing**, **Identity and access**, **Readiness**, and **Seats**. Through the same panel, Ask Claude, a tenant administrator's question can also draw on organization data from any of their organizations and on cross-organization usage totals, which count deactivated organizations too. An **Organization Analytics connector** setting that is off and locked at the tenant level keeps usage and credit reports from Claude.